The second user profile that a platform keeps for a customer who serves Claude onward is for that customer's own customers. Their requests carry this profile, go through the workspace without Enterprise Frontier Safeguards (EFS), and stay separate from the profile for internal use. The platform records which of the two profiles serves which purpose. All of the downstream customers count together as one customer without EFS. A platform that wants to ask about EFS for them contacts its Anthropic account team.